**Q: Base URL for the Zoom Meetings API? And where's the machine-readable spec?**

According to the Meetings reference in the partner-built Zoom plugin (in Anthropic's anthropics/knowledge-work-plugins repository), the base URL is `https://api.zoom.us/v2`. The canonical OpenAPI JSON is at https://developers.zoom.us/api-hub/meetings/methods/endpoints.json, and the plugin's endpoint inventory mirrors that Zoom API Hub document. The reference lists endpoint paths without the base URL, so an entry such as `GET /archive_files`, which lists archived files, corresponds to this full address:

```
GET https://api.zoom.us/v2/archive_files
```

For authentication details, the Meetings reference links to a separate file named `authentication.md`.